**Response length calibration in Claude Sonnet 5**

Claude Sonnet 5 sets the length of a response according to how complex the task is, and it has no fixed default verbosity. In practice, a simple lookup usually gets a shorter answer, while open-ended analysis usually gets a longer one. A product built on the Claude API that relies on a particular output style or level of verbosity might need its prompts tuned to get that result from Claude Sonnet 5.